Two branches of a public library system each connect a catalog server to Claude, and a contractor writing one startup checklist for both finds a token file mentioned in only one branch's notes. He needs to know where the secret comes from in each case.

Both branches run MCP tunnels for Claude Platform (research preview) under Docker Compose, where the compose file reads `TUNNEL_TOKEN` from the host environment. Its value depends on how the tunnel was provisioned.

With programmatic access, where the setup component authenticates through Workload Identity Federation, the token is read from the deployment's `data/` directory:

```bash
export TUNNEL_TOKEN=$(sudo cat data/tunnel-token)
```

In the manual flow there is no `setup` service. The value is the one copied from the Claude Console: on the tunnel detail page, click the eye icon next to **Token**, then the copy icon.

```bash
export TUNNEL_TOKEN='eyJ...'
```